**What comes back after creating an MCP tunnel**

After a successful `POST /v1/tunnels` call, the Claude API hands back the new tunnel's identifier (`id`), its hostname (`domain`), its readable name (`display_name`), its creation and archive times (`created_at` and `archived_at`), and a `type` fixed at `"tunnel"`. Together these fields describe one MCP (Model Context Protocol) tunnel, and the object holding them is called `BetaTunnel`. Create Tunnel is part of the research-preview Tunnels API, which needs `anthropic-beta: mcp-tunnels-2026-06-22` and can change with no deprecation period.